`vouch-verify`, part of the Vouch plugin in the Claude plugin marketplace, runs the vouch adversary against a list of Claims and writes verified verdicts. It is meant for standalone use, without `/vouch-run`, the plugin's pipeline executor. The listing recommends it for someone who already has a JSON file of claims and wants survival scores attached.